A single HTML file with CSS and JS was what Claude built by default when asked for a frontend in claude.ai, Anthropic wrote on November 12, 2025, and the company said this habit limited the quality of the results. The habit had a technical cause: frontends have to be single HTML files in order to render properly in the format that Claude displays beside the chat. That format, interactive and editable content like code or documents, is called an artifact.